**Claude Platform on AWS from Ruby**

*Claude Platform on AWS, Ruby app. Separate gem? One of the Bedrock classes?*

It has a class of its own, `Anthropic::AWSClient`, which is part of the main `anthropic` gem. The Anthropic Ruby SDK's support for Claude Platform on AWS is in beta, and it requires the `aws-sdk-core` gem alongside `anthropic`. The Bedrock classes, `Anthropic::BedrockMantleClient` and `Anthropic::BedrockClient`, serve Amazon Bedrock endpoints instead.

There are two ways to supply your workspace ID. You can pass `workspace_id:` to the constructor:

```ruby
anthropic = Anthropic::AWSClient.new(workspace_id: "your-workspace-id")
```

Alternatively, set the `ANTHROPIC_AWS_WORKSPACE_ID` environment variable, which keeps the value out of your Ruby code.